**Start a thread session for every top-level message** is what claude.ai calls the `thread` reply mode of Claude Tag. In the Claude Tag API (beta, Claude Enterprise organizations only), the mode is an object in a channel's settings:

```json
{"settings": {"reply_mode": {"type": "thread"}}}
```

When a workspace member posts a new top-level message in the Slack channel, Claude starts a session in a thread under it. Some messages don't start a session. The mode might not be available to an organization, and some channels, such as code channels (those started from another channel), can never use it.